**If our organization ends up on Claude Mythos 5.1, do I need to redo the capacity and cost planning I did for Claude Fable 5.1?**

Your planning carries over. Claude Mythos 5.1 offers the same capabilities as Claude Fable 5.1 and shares its specifications and pricing, so figures such as the 1M-token context window and $10 / $50 per million input / output tokens still apply.

What differs is who can use it. Claude Mythos 5.1 is open only to organizations verified through one of Anthropic's verification programs, the Cyber Verification Program being one example. To ask for access, either apply to the program that covers your use case or get in touch with your Anthropic, AWS or Google Cloud account team.